Who should get a Claude Code plugin, and where? In the terminal installer, the answer determines the scope. If only you need it and only in the current repository, choose **Install for you, in this repo only (local scope)**. To enable it for everyone working in the repository, pick **Install for all collaborators on this repository (project scope)**. For your own use across all projects on the machine, select **Install for you (user scope)**.